**Retrying after a request timeout in Python**

An HTTP 408 status means Request Timeout, and Anthropic's Python client started retrying on that status on 2023-10-11. From the same day it could also interpret a server's instruction about when to try again if that instruction was a date in the `retry-after` header. Both behaviors were introduced by release 0.3.14 of anthropic-sdk-python, the Anthropic Python SDK.